**A higher size cap that seems to be ignored**

Sofia raised the maximum content size for Claude Code's telemetry, but logged content still gets cut short. Her company's shared shell profile also sets a general length cap for all instrumented programs:

```bash
export CLAUDE_CODE_OTEL_CONTENT_MAX_LENGTH=262144
export OTEL_ATTRIBUTE_VALUE_LENGTH_LIMIT=32768
```

The first variable is Claude Code's content limit for attributes such as model responses, tool content, system prompts and raw API bodies (default 61440 UTF-16 code units). The second is an OpenTelemetry SDK attribute limit. When `OTEL_ATTRIBUTE_VALUE_LENGTH_LIMIT`, or one of its logrecord and span variants, is set lower than the content limit, Claude Code truncates at the smaller value. It does so to keep the `[TRUNCATED ...]` marker within the SDK limit. Sofia's content is therefore cut at 32768. To get longer content she has to raise the SDK limit as well, and only if her backend accepts values that large.